`author` is a metadata field in `plugin.json`, the manifest of a Claude Code plugin. Its main form is an object with a required `name` and an optional `email` and `url`; an alternative form puts the name, the email in angle brackets and the URL in parentheses into one string. The plugin-dev plugin's manifest reference lists its uses as credit and attribution, contact for support or questions, marketplace display and community recognition.

```json
{
  "author": {
    "name": "Jane Developer",
    "email": "jane@example.com",
    "url": "https://janedeveloper.com"
  }
}
```